# Troubleshooting: status codes from Delete Code Artifact (Claude Compliance API)

These entries cover `DELETE /v1/compliance/apps/code/artifacts/{artifact_id}`, the Claude Compliance API call that permanently deletes a Code Artifact.

**Symptom: 404 on the first delete attempt.**
Two conditions produce this status. Either no Code Artifact with that ID exists, or the Artifact belongs to another parent organization. The status is the same in both cases, so check the ID for mistakes and also check which parent organization owns the Artifact.

**Symptom: the first call returned 200, and a second call with the same ID returns 404.**
This is the expected behavior. A repeated delete of an already-deleted Artifact is answered with 404, not with another 200. A retry that follows an earlier successful request therefore ends in 404 even though the original request worked.

**Symptom: 403 with error code `deletion_not_allowed` where a 404 was expected.**
The endpoint sends this response in place of the 404 when the server cannot delete in every organization that the API key reaches. Error handling that waits only for 404 misses this case, so it needs a branch for 403 that reads the error code.

**Symptom: 200 came back, and it is unclear whether the content has been removed yet.**
A 200 from this endpoint carries a narrow meaning: the deletion is initiated and the Artifact is claimed. Content removal finishes asynchronously, after the response, so the status confirms that the process has begun and does not report that it has ended.